**On our huge monorepo the commit-and-push reminder often never shows up, though it works on small repos. Self-hosted Claude Code runners. Ideas?**

The hook is probably timing out. The reference `Stop` hook settings for self-hosted environments (public beta on Team and Enterprise plans) contain `"timeout": 10`, which allows 10 seconds. The script, `stop-hook-nudge.sh`, runs `git status` with `core.fsmonitor` skipped as part of its hardening, so on a large checkout the command can take longer than that. A `Stop` hook that times out ends the turn with no prompt, and Claude is never asked to commit and push. Raise `timeout` in the Stop hook settings, which are in `~/.claude/settings.json` on the runner host for a runner-level install, and then restart the runners.